# Troubleshooting: new spans appear after upgrading the Anthropic TypeScript Foundry SDK

**Symptom.** An app was moved from version 0.5.0 of the Anthropic Foundry SDK for TypeScript to version 0.6.0. Its exported traces now contain spans that the team did not write, and its requests carry trace context headers.

**Cause.** Version 0.6.0, released on 2026-10-14, added native OpenTelemetry tracing to the client. In OpenTelemetry, a span records one operation within a trace, a tracer provider is what spans are created with, and a propagator supplies the headers that carry trace context. If the app registers a global tracer provider, the Foundry SDK creates spans with it after the upgrade, and those spans are exported together with the app's other traces. The trace context headers on requests come from the global propagator.

**Fix.** Nothing has to change if the spans are useful. If they are unwanted, version 0.6.0 came with two ways to switch the tracing off. The first is an option passed to the client:

```ts
{ openTelemetry: false }
```

The second is a setting:

```
ANTHROPIC_OPEN_TELEMETRY=false
```

**Is downgrading to 0.5.0 a good workaround?** It would give up more than tracing. Version 0.6.0 also added `execution_identity` to Managed Agents agents, so code that relies on that addition should stay on 0.6.0 or later and disable tracing with one of the two switches above.